A logistics company runs automated jobs that use Claude to sort shipping exceptions. The infrastructure engineer already set up machine identities and the federation settings around them once, recording each step in a long checklist. She now has to repeat that for every new environment and wants it scripted.

The WIF Admin API on Claude Platform is the piece to use. It belongs with the platform's organization management APIs and manages three kinds of object: service accounts, federation issuers and federation rules.

She can turn the checklist into code by sorting its steps under those three objects and managing each one through the WIF Admin API. The management operations for service accounts, issuers and rules are described at `https://platform.claude.com/docs/en/manage-claude/wif-admin-api.md`.